**Snapchat Ads – Automations.app**

Snapchat Ads – Automations.app is a plugin listed in the Claude marketplace on claude.com. According to its listing, it offers 12 Snapchat Ads skills. Together they cover campaign planning, vertical creative, targeting, pacing, Snap Pixel and Conversions API QA, reporting, testing, and optimization. The named skills include snapchat-ads-campaign-planning, snapchat-ads-creative-direction, snapchat-ads-audience-review, snapchat-ads-app-measurement, snapchat-ads-commerce-catalog and snapchat-ads-api-report-plan.